**Slack sessions use the model's default effort**

Work requested from `@Claude` in Slack always runs at the default effort of the session's model. A preference saved on the requester's machine doesn't reach the sandbox, and no admin setting stands in for it. Among the Claude Code settings that people might look for in Claude Tag, effort level is therefore one that can't be configured at all.